**Comparing the bond tools of the LSEG Financial Analytics Plugin**

The LSEG Financial Analytics Plugin draws bond analytics from more than one tool category on LSEG's LFA MCP Server. The tools differ in the question that each one answers.

| Tool | Category placeholder | What it returns |
|---|---|---|
| `bond_price` | `~~bond-pricing` | Yield, duration, convexity, DV01, accrued interest |
| `bond_future_price` | `~~bond-pricing` | Fair value, cheapest-to-deliver identification, delivery basket, conversion factors, contract DV01 |
| `yieldbook_bond_reference` | `~~yieldbook` | Security type, sector, ratings, coupon, maturity, issuer |
| `yieldbook_cashflow` | `~~yieldbook` | Future coupon and principal payment schedules |
| `yieldbook_scenario` | `~~yieldbook` | Price and yield under parallel rate shifts |
| `fixed_income_risk_analytics` | `~~yieldbook` | OAS, effective duration, key rate durations, convexity |

DV01 measures the value change for a one-basis-point rate move, and OAS is the option-adjusted spread.

Two of these tools test hypothetical conditions, by different means. `bond_price` accepts an ISIN, RIC, CUSIP or AssetId and supports what-if scenarios through a price or yield override. `yieldbook_scenario` shows how price and yield respond when rates shift in parallel.

Convexity appears twice, once from `bond_price` and once from `fixed_income_risk_analytics`, which pairs it with effective duration and key rate durations. Although `fixed_income_risk_analytics` lacks the `yieldbook_` prefix, it is the fourth member of the Fixed Income Analytics (YieldBook) category.

For market context beyond one bond, `credit_curve` (`~~credit-curves`) is searched by country and issuer type (Corporate, Sovereign, Agency and others) and calculates the credit spread term structure. `inflation_curve`, searched by country or currency, supplies breakeven rates and real yields.